# Pre-Upgrade Checklist: Anthropic Python SDK v1.0

Run these checks on a Python service before it takes version 1.0 of the Anthropic Python SDK, which was released on August 20, 2026.

**1. Confirm the interpreter.** Version 1.0 required Python 3.10 or later. Check laptops, CI images, and production containers.

**2. Search for removed features.** The release dropped long-deprecated surface, including the items below. Each match needs a rewrite.

- The legacy Text Completions API.
- The `temperature`, `top_p`, and `top_k` parameters on Messages methods.
- The tool runner's client-side `compaction_control`.

**3. List every place that builds HTTP objects.** The SDK's HTTP layer moved from `httpx` to `httpx2`, a maintained fork with a compatible API. A custom `http_client`, a `Timeout`, or a transport object now has to come from `httpx2`. Code that uses the `DefaultHttpxClient` helpers can stay, because the helpers did not change.

**4. Check tracing and mocking libraries.** If one of them works by patching `httpx`, add this call at startup:

```python
import httpx2

httpx2.alias_httpx()
```

**5. Review async raw responses.** On the async client, a result obtained through `.with_raw_response` began to need an `await` on its parse step:

```python
message = await response.parse()
```

**6. Configure an AWS region for Amazon Bedrock.** Before v1.0, the `AnthropicBedrock` client defaulted to `us-east-1` when no region was configured. From v1.0 it raised an error in that case. A deployment that depended on the default has to configure its region, even if that region is `us-east-1`.

The v1 migration guide in the `anthropics/anthropic-sdk-python` GitHub repository lists every change with before-and-after snippets.